A computer use environment that doesn't implement zoom needs one extra setting when it adopts the `computer_toolset_20260801` toolset for Claude Haiku 5.5, because the toolset has zoom on unless told otherwise. A developer in that position turns it off in the Messages API request by adding `"configs": {"zoom": {"enabled": false}}`.